Four steps take an investment proposal from first facts to finished files: learn about the prospect, build the proposal's structure, tailor it to the person, and produce the output. This sequence, with customization coming after the structure is set and before the deliverables are made, is the workflow defined by the investment-proposal skill in the meeting-prep-agent plugin of Anthropic's GitHub repository anthropics/financial-services.